A Console Admin who tries to delete a Claude Console organization and is asked to make a payment first is seeing the result of an unpaid amount on the account. Money still owed must be settled before the deletion can continue. The message about this outstanding balance sends the Admin to platform.claude.com/settings/billing, which is the Claude Console Billing page.